**Stopping Claude's replies in one thread with Claude Tag**

You can quiet Claude in a single thread while it carries on everywhere else. Its replies in other threads and at the channel's top level continue, and routine posts and service notices still appear. Anyone who wants to switch this on or off must have the access required to message Claude in that thread. The Claude Tag command for it is `@Claude !mute`, sent on its own inside a thread Claude is part of, and `@Claude !unmute` reverses it.